Hannah, a data engineer, starts a long refactor in Claude Code and leaves for lunch. An hour later she finds that Claude stopped after five minutes, waiting for her to approve a tool call. She would have said yes from her phone if she had been asked.

Permission relay in Claude Code channels covers this case. A channel is an MCP server that connects a Claude Code session to outside systems, and it can opt in to forwarding tool approval prompts. Hannah could then approve or deny Claude's tool use remotely instead of returning to the keyboard.

Relay is something a channel opts into, and it is meant for a channel that has a trusted sender path. Channels are in research preview, and a Team or Enterprise organization must explicitly enable them before Hannah can use one at work.